**Q: A colleague says our software vendor might already have an MCP server we've never heard of, and that Claude for Manufacturing treats that as the best case. Is she right?**

She is. The access-ladder reference in the plugin's custom-connector skill calls Tier 1, an existing vendor-native or hosted MCP (Model Context Protocol) server, "the most common good outcome, and the one most likely to be missed." It explains that several manufacturing vendors have shipped MCP servers quietly, without announcing them anywhere a customer would see. Tier 1 is rated the best available outcome, with no repercussion for landing there. The only thing given up is whatever the vendor's MCP doesn't expose, which should be named explicitly instead of discovered later.